**Policy keys versus Organization settings in Claude Desktop**

A system policy on a computer takes precedence over the Claude Desktop controls in Organization settings (beta, Enterprise plan, Claude Desktop 4.29.0 or later). If the policy sets the key that matches a control, the policy wins on that computer, even when it is less strict than what the owner chose. The "Auto-updates" control has an extra match: `autoUpdaterEnforcementHours`, the key for the hours before Claude is forcefully restarted to apply a prepared update, counts as a matching key too.